**Getting a built Anthropic Terraform provider binary from a checkout**

A developer who wants all required dependencies installed and a provider binary sitting in the repository's root directory needs two commands. This is the development setup for the Anthropic Terraform provider, whose code lives in the GitHub repository anthropics/terraform-provider-anthropic. The first command is the bootstrap script, followed by the build script:

```sh
$ scripts/bootstrap
$ scripts/build-provider
```